None of Claude Platform's four tool context approaches rules out the others. Tool search, programmatic tool calling, prompt caching and context editing each solve a different part of the problem, so they can be used together. One long-running agent might run three at once: tool search to load fewer tool definitions, prompt caching to amortize the cost of the remaining definitions, and context editing to trim stale results as the conversation grows.